Sixteen banks is the most that one person can link to Claude through Personal Finance, the US-only beta for Pro, Max, and Ultra subscribers. Someone who already has 16 needs to unlink a bank to make room for a new one. Below the limit, iOS and Android users add a bank through the gear icon in the page's top right corner, while web and Claude Desktop users look at the top of the page. In both cases the option is labeled "Link another account."